The sysVI reference of the scvi-tools skill (bio-research plugin, `anthropics/knowledge-work-plugins`) addresses the case where datasets from different systems, meaning different technologies or studies, have different gene sets. It finds the shared genes by intersecting the `var_names` of the two AnnData objects and prints how many there are. If too few genes are common, it suggests using gene mapping or imputing the missing genes.

```python
common_genes = adata1.var_names.intersection(adata2.var_names)
print(f"Common genes: {len(common_genes)}")
```